**Q: Before I point `hillclimb` at my evaluation set, could it start running up API charges the moment I invoke it?**

No. `hillclimb`, a command of the Claude API skill, spends nothing until you approve. It first asks four questions, then presents a plan, then waits. Once approved, it looks for a cheaper or better configuration by testing changes such as effort level, model and prompt edits against your evaluation set.

In Anthropic's first search on tau2-bench retail (September 6, 2026), the last question began: `One pass over the full set is 114 cases x 1 rep on claude-opus-5, roughly 22 minutes.` The plan for that search left the user simulator, grader, caching, temperature and tasks unchanged.